**Design note: permissions with organization-wide reach on Claude Platform on AWS**

A team is writing IAM policies for developers who each work in one workspace of Claude Platform on AWS. Several actions in the `aws-external-anthropic` namespace reach beyond a single workspace, and this note records how the design treats them.

**Telemetry export.** Telemetry destinations, managed under `/v1/organizations/telemetry_destinations`, can export telemetry from all workspaces in the organization and from all regions. The design gives `CreateAccountTelemetryDestination` and `UpdateAccountTelemetryDestination` only to a platform role trusted with that full set of telemetry.

**Guardrail for developer roles.** Denying `Create*`, `Update*` or `Delete*` was rejected, since workspaces could still be added to or removed from a destination. The developer policy denies six actions by name, which blocks all writes on those routes:

- `CreateAccountTelemetryDestination`
- `UpdateAccountTelemetryDestination`
- `DeleteAccountTelemetryDestination`
- `TestAccountTelemetryDestination`
- `AddTelemetryDestinationWorkspace`
- `RemoveTelemetryDestinationWorkspace`

**Claude Console sign-in.** `AssumeConsole`, the action that opens the Claude Console, is left out of the developer policy. A Claude Console session is organization-wide, and certain pages do not check IAM actions. On those pages an Admin or a Developer alike can read usage, cost and rate limits for the whole organization, whatever the IAM policies say. Only people cleared to see and act on the entire organization receive the action.

**Audit classification.** CloudTrail records telemetry destination actions as Management events, meaning control-plane operations, alongside workspace, external key, compliance and rate limit increase request actions. Vault and webhook actions are Management events too, because they hold vault credentials and webhook signing secrets and benefit from default-on audit logging.